The Compliance API for Claude Enterprise has no endpoint that lists the network connections attempted by a session in the cloud. This limit applies when a claude.ai chat continues in such a session and is retrieved with Get chat messages. What a reviewer can learn about network activity comes solely from the tool calls and tool results that the endpoints return.